The `/fast` command in Claude Code runs on Claude Opus 4.8 by default, as of Anthropic's changelog entry of May 28, 2026.

```
/fast
```

The change was announced together with fast mode support for Opus 4.8. Fast mode runs that model at 2.5 times its normal speed, and Anthropic described it on that date as a research preview.